# How Claude Reaches Outside Tools: Remote Connectors and Desktop Extensions

Claude has two routes to the tools a person works with. One runs through the web and uses remote connectors. The other runs through the Claude Desktop app and uses desktop extensions. The main practical difference between them is where the connected tool can be used afterward.

Remote connectors are the usual case. Most connectors are remote, and the remote kind is the default choice. A remote connector works on every Claude surface: the web, mobile, Cowork, Claude Desktop and Claude Code. The connection is made one time. After that, the tool is available on each of those surfaces, and none of them needs extra setup. A person who connects a tool while working in a browser can use it from a phone later in the day.

Desktop extensions have a narrower reach. An extension runs locally, on the person's own computer, and it is available only in Claude Desktop and Claude Code. Claude on the web and Claude on mobile cannot use it.

Plugins work with both routes. A Claude plugin can bundle MCP servers (MCP is an open standard), and those servers may be remote, local, or a mix of the two in a single plugin. A plugin is therefore not tied to one side of the division. Whether it takes the web route, the local route or both depends on the servers that it carries.